One morning Wei, who owns his engineering consultancy's Claude Team organization, notices a half-finished estimating workflow in the shared library. A junior analyst posted it the evening before, and nobody had looked it over. Wei likes staff contributing, but he wants to see their work before the whole firm can use it.

The control he needs is Publishing, the setting that governs users publishing skills (packaged workflows) and plugins to the organization library. When Publishing is set to "Open," anything a user publishes goes straight to that library without review and is available to everyone in the organization.

Setting Publishing to "Requires review" adds owner approval, so an owner checks each skill and plugin before it reaches everyone. That approval covers publishing to the organization. Skills shared peer-to-peer or with a group, where that sharing is enabled, don't require owner approval.